**What does the sensitivity label JSON look like?**

*I'm writing a parser for Purview labels from Claude's Compliance API and need the shape before I have real data. Is it just a string with the label name?*

It's an object named `purview_sensitivity_labels`. Its `type` tells you whether Anthropic read the file's Microsoft Purview sensitivity labels, and its `labels` array holds one entry per label found:

```json
{
  "purview_sensitivity_labels": {
    "type": "found",
    "labels": [
      {
        "label_id": "1e5447a7-0548-4856-b1af-4c253c3ad016",
        "entra_tenant_id": "f44a5b26-9898-45b5-9cf1-e62a1a758d3c",
        "set_at": "2026-09-30T14:02:11Z",
        "has_protection": false
      }
    ]
  }
}
```

Branch on `type` first, then read the entries. The whole field can be absent or `null`, and within an entry only `label_id` is always present. This field is part of a beta for Claude Enterprise organizations.